Which models belong in the dropdown of a desktop automation builder, where customers choose the Claude model that will click and type for them? The models that support Claude Platform's computer use tool in some version are:

- `claude-fable-5-2`, `claude-fable-5-1`, `claude-fable-5`
- `claude-mythos-5-2`, `claude-mythos-5-1`, `claude-mythos-5`
- `claude-opus-5-6`, `claude-opus-5-5`, `claude-opus-5`
- `claude-sonnet-5-6`, `claude-sonnet-5-5`, `claude-sonnet-5`
- `claude-haiku-5-5`, `claude-haiku-4-5-20251001`
- `claude-opus-4-8`, `claude-opus-4-7`, `claude-opus-4-6`, `claude-opus-4-5-20251101`
- `claude-sonnet-4-6`

The builder can't send one tool definition to all of them, because not every model accepts every version of the tool. Claude Opus 5.5 on the Claude API takes only `computer_toolset_20260801` and returns a 400 error otherwise. Claude Opus 4.7, Claude Opus 4.6, Claude Sonnet 4.6 and Claude Opus 4.5 work only with `computer_20251124`, which requires a beta header. Each dropdown entry should therefore store the tool version that its model accepts.